A developer adding a feature to a Zoom Video SDK application on Linux can follow the same three steps whichever feature it is: obtain the singleton or helper object, implement the delegate that receives callbacks, and then subscribe and use. That claim comes from the SDK architecture pattern guide for Video SDK on Linux, which ships inside the Zoom plugin. Found at `partner-built/zoom-plugin` in the Anthropic GitHub repository `knowledge-work-plugins`, it is a Claude plugin meant for planning, building and debugging integrations with Zoom.